**Am I right that, with the Folder plugin for Claude, a shared link can have a password and an end date, and can be switched off later?**

Yes, all three appear in the description of `folder-sharing`, a skill in the Folder plugin in the Claude Marketplace. The skill covers sharing a file or a folder from Folder with a link, and it lists these options: anyone with the link, a password, anyone, and an end date. Stopping a link is covered too. For company sharing and invites, the description says that the skill covers where those are set. The listing points to this skill when the person asks for a link.